Suppose an administrator removes a service account's access on Claude Models on Google Cloud (Anthropic managed) and finds that an agent session it started keeps running, as does its deployment. This is expected. The platform verifies access only at creation time for both kinds of resource, never during execution. The behavior belongs to Managed Agents, which is reached on this platform through the same beta SDK client used for other calls.